**The Secrets behind a Helm install of a Claude Enterprise MCP tunnel**

A Helm install of an MCP tunnel stack keeps its credentials in Kubernetes Secrets. Deleting them is the last step of removing the tunnel in Claude Enterprise, and it stops a new install from using the certificate authority (CA) again. An install can hold these five:

| Secret | Contents |
| --- | --- |
| `mcp-tunnel` | The CA and server certificate that setup stored |
| `tunnel-connect` | The connect token |
| `tunnel-setup` | The setup token |
| `tunnel-ca` | A CA of your own |
| `tunnel-tls` | A server certificate of your own |

Replacing a connect token or your own CA changes that Secret's name, so list what exists with `kubectl -n mcp-tunnel get secrets` instead of trusting the table. Look for the `mcp-tunnel` Secret and each one you created for a token, a CA or a certificate. Then edit the delete command so that it names each of them, and check the result:

```bash
kubectl -n mcp-tunnel delete secret mcp-tunnel tunnel-connect
kubectl -n mcp-tunnel get pods,secrets
```

Nothing from the install should appear, apart from any renewal pods that stay on Argo CD. A failed setup Job, or its pods, may still be listed. This command removes the Job and its objects:

```bash
kubectl delete job,sa,role,rolebinding,netpol -n mcp-tunnel \
  --field-selector metadata.name=mcp-tunnel-setup
```

With Argo CD, an object that stays needs its `argocd.argoproj.io/hook-finalizer` finalizer removed, for example with `kubectl edit`.

Repeat the cleanup on every install, each with its own cluster context, name and directory. Backups of these credentials are deleted when no install uses the CA.